The backend of a sports-statistics site has a research agent on Claude Opus 4.8 and a quick-answer agent on an earlier Haiku model. Both stall when they query the slow match archive, and the developer wonders whether fixing that means replacing both models.

Async tools in Claude Managed Agents (beta) address the stall, since the agent keeps answering while a script waits for the tool's result. The research agent can stay as it is: Claude Opus 4.8 is the one model before the Claude 5 generation on the supported list. The quick-answer agent has to move, and Claude Haiku 5.5 is the sole Haiku model listed.

Both Claude Opus 4.8 and Claude Haiku 5.5 are supported on the Claude API, Claude Models on Google Cloud (Anthropic managed), and Claude Platform on AWS. On any of them, she sets `async_tools` to `{"type": "enabled"}` when creating the session.